A dental practice platform runs two Claude API workloads: a chart summarizer that reads patient records, and a marketing analytics tool that uses code execution and touches no patient data. The developer's plan is one organization with two workspaces, with HIPAA controls switched on for just the first.

HIPAA readiness can't be scoped that way, because it is enforced at the organization level. In a HIPAA-enabled organization, a request can be refused with a `400` error for features that aren't eligible:

```json
{
  "type": "error",
  "error": {
    "type": "invalid_request_error",
    "message": "The requested features are not available for HIPAA-configured organizations: code_execution."
  }
}
```

A company that needs both HIPAA-ready and general-purpose API access should use a separate organization for each. Here the summarizer goes in the HIPAA-enabled organization and the analytics tool in the other.